During a tool call in Claude Code, an MCP server may ask the user for input, a request known as an elicitation. Hooks, the user-defined handlers that run automatically, can act at two points in that exchange. The server's request triggers the `Elicitation` event. Once the user has answered, and while the answer has not yet gone back to the server, `ElicitationResult` fires.